# Briefing: Services, Integrations and Dependencies in the PagerDuty API

**Background.** The PagerDuty plugin in Anthropic's `claude-tag-plugins` repository ships the `pagerduty-api` skill. Its file `references/api.md` catalogues endpoints from incidents and alerts through schedules, on-calls, teams, analytics and Events API v2. Setup matters, including auth headers, the `pagerduty()` curl helper and the REST-vs-Events-v2 split, are in `SKILL.md`, and the official docs are at `https://developer.pagerduty.com/api-reference/`. This briefing covers its service endpoints.

**Services.** `GET /services` returns the list and accepts `query`, `team_ids[]`, `include[]` (`escalation_policies`, `teams`, `integrations`) and `sort_by` (`name` or `name:desc`). A single service at `/services/{id}` can be read, updated or removed with GET, PUT and DELETE. A new one comes from `POST /services`, shown here in shorthand where bare keys await values:

```
{"service":{"type":"service","name","description",
 "escalation_policy":{...},
 "alert_creation":"create_alerts_and_incidents",
 "incident_urgency_rule":{...},
 "auto_resolve_timeout","acknowledgement_timeout"}}
```

**Integrations.** Monitoring systems need a routing key for the Events API, and an integration supplies it. `POST /services/{id}/integrations` creates one:

```
{"integration":{"type":"events_api_v2_inbound_integration","name"}}
```

The routing key is the integration's `integration_key`. One integration is read or updated at `/services/{id}/integrations/{iid}` with GET or PUT. No GET lists them, so a service's integrations are fetched through the service itself with `GET /services/{id}?include[]=integrations`.

**Dependencies.** The path depends on the kind of service. For a business service the call is `GET /service_dependencies/business_services/{id}`, and for a technical service it is `GET /service_dependencies/technical_services/{id}`.